Output at $75 per million tokens (MTok), three times the $25 of Claude Opus 4.5, identifies two retired Opus models. Their base input rate is $15 / MTok, their prompt cache reads (hits and refreshes) are $1.50 / MTok, and their cache writes are $18.75 / MTok for the 5-minute cache and $30 / MTok for the 1-hour cache. One is Claude Opus 4.1, which remains on Bedrock and on Claude Models on Google Cloud (Google managed). The other is Claude Opus 4, whose only exception to retirement is Claude Models on Google Cloud (Google managed).